**Q: Hi! I'm charting daily spend per person from the Claude Enterprise cost report. Why is each row's `ending_at` null, and when it's filled in, is that moment included?**

A row's `ending_at` is null unless you set `bucket_width`. With it set, the legacy per-user cost endpoint (Claude Enterprise plan, `read:analytics` scope) returns the end of the row's UTC time bucket as an RFC 3339 timestamp. That end is exclusive and equals the row's `starting_at` plus one `bucket_width`, so a `1d` bucket starting `2026-09-01T00:00:00Z` ends at `2026-09-02T00:00:00Z`. The `ending_at` query parameter is required when you use `bucket_width`.

```bash
curl -G https://api.anthropic.com/v1/organizations/analytics/user_cost_report \
    -H 'anthropic-version: 2026-10-21' \
    -H "Authorization: Bearer $ANTHROPIC_API_KEY" \
    -d 'starting_at=2026-09-01T00:00:00Z' \
    -d 'ending_at=2026-09-08T00:00:00Z' \
    -d 'bucket_width=1d'
```